**Prototype here, ship there**

A contractor is prototyping a dispatch agent for a plumbing franchise: it reads a job request and proposes a technician. She builds against the Claude API on her laptop, but the franchise has not decided whether production will run on AWS, Google Cloud, or Microsoft's cloud.

Claude Sonnet 5.6 (`claude-sonnet-5-6`) suits a narrow task like this, since it was built for well-scoped coding, agent, and enterprise workloads. Its release on December 21, 2026 covered six platforms:

- the Claude API
- Amazon Bedrock (`bedrock-runtime`)
- Claude Platform on AWS
- Claude Models on Google Cloud (Anthropic managed)
- Claude Models on Google Cloud (Google managed)
- Claude in Microsoft Foundry

Every provider under consideration appears on that list, with two routes each on AWS and Google Cloud, so she can commit to the model before the franchise picks its cloud.